A help desk technician runs a setup script on a company-managed Windows laptop, and it fails before carrying out a single step. The only recent edit added a long dash and some curly quotation marks to a message.

The CLAUDE.md of the anthropics/financial-services repository explains this failure. Windows PowerShell 5.1, which it describes as still the default shell on managed Windows, decodes a `.ps1` file that has no BOM (byte order mark) using the machine's ANSI code page rather than UTF-8. An em dash or curly quote then turns into mojibake, meaning garbled characters from decoding with the wrong encoding. That garbage can contain a literal `"`, which terminates a string and makes the whole script fail to parse. The repository's rule is to keep `.ps1` files pure ASCII and write `--` in place of an em dash.